**On-demand loading versus loading at startup**

In a main Claude Code conversation, skills load on demand. A custom subagent can work differently, holding the complete content of chosen skills from the moment it starts. Setting this up takes two steps in order: first confirm that the skills are present in the `.claude/skills` directory, then name them in the `skills` field of the subagent's markdown file.